The cold-start-interview skill sets up the employment-legal plugin in Anthropic's claude-for-legal GitHub repository, and it scripts the first words Claude says in the interview. Claude begins: "Employment law is the practice area where 'it depends' is most often the honest answer." It follows with a request for the user's map, saying it can't tell them anything useful until it learns where their people are and what they have already dealt with. The interview is started with `/employment-legal:cold-start-interview`.